The cheapest-looking mid-tier option in one frontier-hard Claude migration was never tested. Running the mid tier at low effort was projected to cost less than the configurations the program did evaluate, yet no eval run was spent on it. A rule-driven replay fires it right after the higher tier's medium-effort cell is promoted to incumbent, and on a fail would move right to medium effort. That ordering comes from the model × effort walk.